**Anthropic Python SDK + Bedrock + EFS: does the workspace ID argument take my project ID?**

It doesn't; that argument does not name the Bedrock project. The SDK's `bedrock-runtime` client uses `InvokeModel` underneath, so an Enterprise Frontier Safeguards (EFS) request carries the end customer's project ID in the `X-Amzn-Bedrock-ProjectIdentifier` header. Install the latest Anthropic SDK and its Bedrock package, then add the header through `extra_headers` and pass the project's linked user profile as `user_profile_id`:

```python
from anthropic import AnthropicBedrock

client = AnthropicBedrock(aws_region="us-east-1")

message = client.messages.create(
    model="us.anthropic.claude-fable-5-2",
    max_tokens=128,
    messages=[{"role": "user", "content": "Hello"}],
    user_profile_id="uprof_011CZkZCu8hGbp5mYRQgUmz9",
    extra_headers={"X-Amzn-Bedrock-ProjectIdentifier": "proj_abc123def456"},
)

print(message.content)
```

Use the project's own Region for `aws_region`.